**Q: Billing other organizations sounds like a privileged job, so I assumed the Linked billing service account's federation rule should get `org:admin`. Right?**

No, leave `org:admin` off. That scope covers the whole Admin API, and the guidance for the Linked billing beta on Claude Platform is not to add it.

The federation rule is what lets your back end call the Claude API as the operator service account, the one account able to bill your linked customers. Keep the rule's default scope, `workspace:developer`. Your back end needs that scope for three jobs: creating user profiles, checking whether customers are linked, and unlinking them. In practice, the scope requires no edit when you create the rule.